Cox Automotive built a sandbox environment early in its exploration of generative AI, because it needed a solution that matched its rigorous standards for enterprise deployment. The team used the sandbox to evaluate major large language model providers methodically through direct API testing. Anthropic's case study reports that Claude stood out in this evaluation for strong performance on three metrics: latency, cost and accuracy.